**Timing the moment text first appears**

Elin develops a newsroom research helper. Reporters complain that answers "take forever to start," but her logs record only how long the whole reply took. What she needs is time-to-first-token (TTFT), the delay before the first visible text.

Streaming with the Anthropic Python SDK exposes that moment. The Claude Cookbook's speculative prompt caching example (May 15, 2025) opens a stream on an `AsyncAnthropic` client, iterates over `text_stream`, and notes the elapsed time at the first chunk that is not blank:

```python
start_time = time.time()
first_token_time = None
async with client.messages.stream(
    messages=[full_message],
    model="claude-sonnet-5-5",
    max_tokens=4096,
) as stream:
    async for text in stream.text_stream:
        if first_token_time is None and text.strip():
            first_token_time = time.time() - start_time
            break
    response = await stream.get_final_message()
```

The `text.strip()` check skips whitespace-only chunks, and `full_message` holds Elin's context and question.